A brewery's tasting-note generator inherited a line that stamps an API version onto every Claude request. The new maintainer can't tell whether deleting it would break anything.

With the Anthropic Python SDK, the line isn't needed. The SDK automatically sends the `anthropic-version` header, set to the API version for that major version of the SDK. Overriding default headers might result in incorrect types and other unexpected or undefined behavior in the SDK, which is a reason to remove the line unless there is a real need for it.

When an override is needed, it can be set for the whole client or for one request:

```python
from anthropic import Anthropic

client = Anthropic(
    default_headers={"anthropic-version": "My-Custom-Value"},
)

client.messages.with_raw_response.create(
    max_tokens=1024,
    messages=[{"role": "user", "content": "Hello, Claude"}],
    model="claude-opus-5-6",
    extra_headers={"anthropic-version": "My-Custom-Value"},
)
```